# Design Note: Credentials and Data in the Claude Desktop Box Connector

**Scope.** Claude Desktop deployed on third-party inference, connecting to Box's remote MCP server.

**Origin of the credentials.** An admin starts in the Box Admin Console by creating integration credentials for the Box MCP server, as Box's remote MCP server guide describes. The redirect URI is `http://127.0.0.1:53280/callback`. Box generates a client ID and a client secret, and the admin copies both.

**Delivering the secret by script.** With the Enterprise Admin Console, a client secret helper script on every device provides the secret. Its entire stdout must be the JSON object `{"clientSecret": "…"}`, with no other output. Device management distributes the script, and its folder must be one that only administrators can change.

**Delivering the secret inline.** Organizations that manage Claude Desktop through MDM or a bootstrap server instead of the console can place the secret in the entry itself:

```json
{
  "name": "Box",
  "transport": "http",
  "url": "https://mcp.box.com",
  "oauth": {
    "clientId": "YOUR_BOX_CLIENT_ID",
    "clientSecret": "YOUR_BOX_CLIENT_SECRET",
    "authorizationServer": ["https://api.box.com"]
  }
}
```

**Data path.** Devices communicate with Box without an intermediary, so Box tokens and Box data never pass through Anthropic's infrastructure. The inference provider is a different matter: anything Claude reads from Box becomes conversation content, and the conversation goes to the provider the organization uses for inference.